**`claude_code.session.count` after Claude Code 2.1.326**

`claude_code.session.count` can fall for an organization after Claude Code 2.1.326, according to Anthropic's changelog. That version changed Cowork cloud sessions to hold the organization's OpenTelemetry export until the first turn. A session that gets no message now sends nothing, and the count can drop as a consequence of those silent sessions.